**We maintain one Ruby service and one PHP service, both calling Claude on Amazon Bedrock. Is bearer token setup the same idea in each?**

Yes. Both Anthropic SDKs treat the bearer token as an API key and take it together with a region. Ruby uses keyword arguments:

```ruby
require "anthropic"

client = Anthropic::BedrockClient.new(
  api_key: "your-bearer-token",
  aws_region: "us-west-2"
)
```

PHP uses a static method from the `Anthropic\Bedrock` namespace, with the token first and the region second:

```php
<?php

use Anthropic\Bedrock;

$client = Bedrock\Client::withApiKey('your-bearer-token', 'us-west-2');
```

The token stands in for AWS credentials in either language. For models numbered 4.6 or lower, such as `us.anthropic.claude-opus-4-6-v1`, pin both SDKs to a version from before API version `2026-10-21`, which those models don't support on Bedrock and can answer with a 400 error.